**Do a couple of scripts count as a "pipeline" for Claude Tag?**

*I keep seeing that word. We have nothing fancy, only two scripts that a teammate wrote to call the Claude Tag API.*

They count. For the Claude Tag API, a pipeline is simply the scripts or Terraform configuration that call the API, so your two scripts fit the definition. The term matters for Claude Tag read-only mode, an organization setting that makes the pipeline the main source of Claude's settings. It does this by having claude.ai and Slack refuse most manual changes, although some exceptions remain. Note that the Claude Tag API is a beta, and only Claude Enterprise organizations can use it.